A retailer's nightly inventory summary, run on a schedule by Claude Managed Agents, stopped appearing a week ago. A colleague had archived the environment it used, and nobody noticed that the schedule had halted.

The webhook `deployment.paused` would have flagged it. It fires when a scheduled deployment is paused, either by request or automatically after a scheduled run fails with a non-recoverable error. An archived subagent and an archived or missing environment are such errors.

Recoverable failures behave differently. They do not auto-pause the deployment, and rate limits belong in this group, so a rate-limited night yields no `deployment.paused` event.

Subscribe an HTTPS endpoint to `deployment.paused` in Console under Manage -> Webhooks and alert on it. Because a deliberate pause triggers the same type, the alert should not assume a failure; fetch the deployment for its current state.